**Can I hook my old Hotmail address up to Claude, or is the Microsoft connection only for company accounts?**

Your Hotmail address will work. Anthropic announced the option in a changelog entry titled "Connect a personal Microsoft account to Claude", which lists the account type as Individual. It says you can connect your own Outlook.com, Hotmail, Live, or MSN account to Claude, and doing so links two Microsoft services: Outlook and OneDrive. The connection is made through Claude's Microsoft 365 connector, where the connect dialog offers Personal account alongside Work or school account. For a Hotmail address, Personal account is the one to pick.